**Beginner question. What is context editing, and does it act the same on both recent Sonnet models?**

Context editing is a beta feature of the Claude API that can clear old tool results out of a conversation. The two models differ in what happens just before the clearing: Claude Sonnet 5.5 gets a warning first, and Claude Sonnet 5.6 gets none.

That matters for an agent that needs something from an early tool call, such as a search result, much later in the task. Since the difference produces no API error, you have to test for it yourself. Check that your agent on Claude Sonnet 5.6 saves the results it needs while they're still in the conversation.